**Q: Do I have to supply a GitHub token just to mount an open-source repo in a Managed Agents session? I thought it was always required.**

Not for a public repository. Version 12.47.0 of the Anthropic C# SDK, released on 2026-09-10, added support for mounting public GitHub repositories in Managed Agents sessions without an `authorization_token`. The change was stated for public repositories only, so don't read it as covering private ones.

The same release brought a second Managed Agents feature, auto mode tool permissions. That item appeared again in the notes for version 12.48.0 (2026-09-15), but 12.47.0 was the first release to list it. If your C# project is on 12.46.0 (2026-09-04) or earlier, it predates both additions and needs an upgrade.